To account for mobile browser chrome, a Zoom iframe's height becomes `calc(100vh - 60px)` under `@media (max-width: 768px)`. Its base styles are `width: 100%`, `height: 100vh` and `max-height: 720px`, inside a container centered by `margin: 0 auto` with `max-width: 1280px`. That container is the `.zoom-container` class from the mobile responsive example in Web SDK Embedding, a guide in the Zoom plugin for Claude.